The HIPAA status of Claude Managed Agents, Anthropic's pre-built agent harness in beta, is "Not eligible". The status reaches all Managed Agents sub-features, with none listed as an exception. It follows from the product's stateful design, in which sessions keep conversation history, sandbox state and outputs server-side. In addition, using cloud or self-hosted sandboxes requires an organization that has not enabled HIPAA readiness.